**What the MCP Interceptors Working Group Counts as Success**

The Model Context Protocol (MCP) has an Interceptors Working Group whose purpose is to standardize how context operations are intercepted, validated and transformed during the agentic lifecycle. Its initial charter was entered in the group's changelog on 2026-04-21, and that charter lists the outcomes by which the group measures its work.

The first outcome is a specification. The group wants an accepted SEP, the proposal format through which the interceptor primitive is to be specified. That SEP has to define three things. One is the primitive itself, with its two types: validators, which inspect an operation and return a pass/fail decision, and mutators, which transform context payloads. The second is lifecycle event hooks, which attach interceptors to operations such as tool calls, resource reads, prompt gets, sampling and elicitation. The third is trust-boundary-aware chain execution. In the 2026-04-21 charter, SEP-1763: Interceptors had Draft status, so this criterion was still open.

A second outcome is working code. Reference implementations are expected in no fewer than two Tier-1 SDKs, and the charter names Go and C# as those SDKs. Both work items were marked In Progress.

Interoperability is a further test. Interceptors are meant to be discoverable and invocable through MCP's existing JSON-RPC patterns wherever they run, and the group has to demonstrate this across three deployment models: in-process, sidecar and remote service. The criterion addresses the problem that motivated the group, namely sidecars, proxies and gateways for cross-cutting concerns that are largely non-reusable and non-interoperable.